Packing the meaning of a passage into a vector of numbers is a job for a neural network, and in that respect an embedding model resembles a generative model: both depend on such networks to capture semantic context and compress it. The quality of Voyage AI's embeddings is attributed to research work on each part of the process, with architecture, data gathering, loss functions, and optimizer choice among the parts that get tuned. Anthropic has no embedding model, and Voyage AI by MongoDB is one of several vendors that a developer building with Claude should assess.